A fintech startup's old login service automatically adds and updates employee accounts in Claude Console whenever HR changes a record. Its platform engineer, Wen, is about to replace that service and doesn't want the old one sending changes halfway through.

That automatic sync is SCIM provisioning, and stopping it is the first step in switching the identity provider (IdP) of a Claude or Console organization that already has single sign-on configured. Wen makes the change on the current IdP's side: he disables SCIM pushes by stopping Create/Update events there. This prevents any sync signals from being sent during the migration.

The step is done only if applicable, meaning the organization uses SCIM. After disabling the pushes, Wen waits approximately one hour before the next step, which is setting the provisioning mode to "Invite only" on the "Identity and access" page of all connected organizations.